Having learned that pipes into Anthropic's `ant` CLI can be missed, a developer on a fleet-telematics product uses here-strings (`<<<"$body"`) everywhere. Next she needs to store a mapping service's secret in a vault, a beta resource, and reaches for the same habit.

This call needs a different form. A here-string can place the body in a temp file, and on `beta:vaults:credentials create` the required `auth` field holds the secret. The form to use is:

```sh
printf '%s' "$body" | ant beta:vaults:credentials create ...
```

The `...` stands for the command's other flags. `printf` avoids the temp file. It is still a pipe, and `ant` checks stdin only once, waiting up to 10 ms, but a miss is harmless here: because the secret sits in a required field, `ant` stops and sends nothing if it doesn't receive that body.